**Q: How cheap is it to read from the prompt cache on Claude? Just give me the one number.**

No single number covers every model. A prompt caching read is priced as a share of the model's base input price, and that share varies:

- 2.5% on Claude Fable 5.2, Claude Mythos 5.2, Claude Fable 5.1 and Claude Mythos 5.1
- 5% on Claude Opus 5.6, Claude Opus 5.5, Claude Sonnet 5.6 and Claude Sonnet 5.5
- 10% on the other models

For example, Claude Haiku 4.5 has a $1 / MTok input price and falls under the 10% rate, so its cache reads cost $0.10 / MTok. Claude Opus 5.6 has a $4 / MTok input price at the 5% rate, which works out to $0.20 / MTok.